# Routing events by their prefix

The type string of a persisted event in Claude Managed Agents (beta) has two parts, `{domain}.{action}`. A small Python helper can therefore sort persisted events before any detailed handling.

```python
DOMAINS = {"user", "agent", "session", "workflow_run"}

def split_type(event_type):
    domain, _, action = event_type.partition(".")
    if domain in DOMAINS:
        return domain, action
    return None, event_type
```

The fallback branch matters. Event deltas exist only on the stream and do not follow the convention, so they need separate handling. The `workflow_run` domain appears on a session's stream when its agent has dynamic workflows turned on.

**Inside the `agent` domain**, similar names carry different amounts of information. `agent.message` holds the response content blocks. `agent.thinking` holds no thinking content at all. It only signals that the agent is moving forward through extended thinking. `agent.thread_context_compacted` is a notice that conversation history was compacted to fit the context window.

**Inside the `session` domain**, two events feed stored records. `session.updated` follows an update request that changed at least one field and lists only the changed fields, so it should be merged into a saved copy of the session, not replace it. The changes take effect on the next turn. `session.usage` is a snapshot of cumulative usage totals and tracked list cost, plus the budget when the session has one. Because it is cumulative, the newest snapshot replaces the older one.

**One limit on reuse.** Handlers keyed on stream names cannot be assumed to work for webhooks, whose event types are listed separately. The action for an idle session is `status_idle` on the stream, while the webhook type is `session.status_idled`.